For a tech/IP, healthcare, real estate, government contractor or regulated financial deal, a team can customize its review columns with the additions in `corporate-legal/skills/tabular-review/references/ma-diligence-columns.md`, whose M&A diligence standard is the default schema of the `diligence-grid` cookbook in anthropics/claude-for-legal. The data-room connection may need adapting too. Only Box and Google Drive are on by default; making iManage or Datasite primary means flipping `default_config` in `agent.yaml`, and Intralinks or Datasite requires adding its MCP URL through new entries in `mcp_servers` and `tools`.